Neither extreme is free for an agent that works through long coding tasks with Claude. In the published Anthropic runs, paying a large multiple more at the top settings returned little, while every notch downward saved substantial money and cost a few points of pass rate, in single digits. Choosing a position between those ends means choosing an effort level, passed as `output_config.effort` on Claude API models that accept it, and the figures should be re-measured per model and workload.